**Q: When Claude Code reviews my code, the problems sometimes appear as a neatly structured list. What produces that, and what goes into each item?**

That list comes from `ReportFindings`, a built-in Claude Code tool that hands code-review findings over in structured form so Claude Code can render them. Each finding carries a file, a summary, and a failure scenario. Claude may also attach a `category` slug, for example `correctness` or `test-coverage`, but that field is optional, so some findings may arrive without one. Claude calls `ReportFindings` when the code-review instructions that are currently active tell it to, which explains why you see the structured list only some of the time.